**I'm compiling a triage checklist for our on-call team. What should they look at when a Plugins API call returns 400?**

For the Claude Enterprise Plugins API, start with these causes:

- The input is invalid.
- The operation does not apply to that plugin or marketplace.
- The URL has a query parameter that the endpoint does not recognize.
- The organization is not a Claude Enterprise organization.

Next, check whether the request sends the `ce-plugins-2026-09-01` beta. A request without it also gets `400` when its `anthropic-version` header is missing or invalid, when it sends a beta that the API does not recognize or that your organization has no access to, or when it sends two betas that conflict.